Warehouse staff keep asking a support lead what happens when they press "OK" under the order bot's messages. Some think it confirms the order, and others think it only dismisses the notice.

For Zoom Team Chat chatbot cards, the message card reference in the partner-built Zoom plugin (anthropics/knowledge-work-plugins repository) recommends clear, action-oriented button labels. Its good examples are "Approve Request", "View Details" and "Cancel Order", each of which names an action. It advises against vague labels, and lists "OK", "Click Here" and "Button" as the ones to avoid.

The label is the `text` property of an item in the `actions` component, so the fix is to rewrite that string, keeping it within the 40-character limit for button text:

```javascript
{
  "type": "actions",
  "items": [
    { "text": "Cancel Order", "value": "reject", "style": "Danger" }
  ]
}
```